**Updating `model` on an agent definition**

An agent definition in Claude Managed Agents (beta) holds a `model` field (`Model` in C# and Go), and updating it is how the agent moves to a new Claude model. The change takes effect on the next session you create, except in certain cases that keep the old model. This Python sample updates a retrieved `agent` to Claude Opus 5.6 with an effort level and an inference geo pin; change or remove those two settings to match your choices.

```python
updated_agent = client.beta.agents.update(
    agent.id,
    version=agent.version,
    model={
        "id": "claude-opus-5-6",
        "effort": "medium",
        "inference_geo": "us",
    },
)
```